**Three ways in for a key, two for a token: `ant` v2.0.0**

An API key has three replacements for its removed flag in version 2.0.0 of the `ant` CLI for the Claude API, and an authentication token has two. For the key: log in with `ant auth login`, pipe it to `--api-key-stdin`, or export it. For the token: pipe it to `--auth-token-stdin` or export it.

```bash
export ANTHROPIC_API_KEY="$KEY"
ant models list
```

The first-run prompt of `ant apply`, the multiple-sources note, and `ant auth status` no longer mention the old flags. They print only `ANTHROPIC_API_KEY` and `ANTHROPIC_AUTH_TOKEN`.